**Q: Is there a case where a fallback credit token simply can't be used? My agent ran server tools with a forced tool, then got refused.**

Yes, and you've hit it. Fallback credit (beta on Claude Platform, header `fallback-credit-2026-07-01`) has two retry forms: resending the original body, or appending the refusal's partial response. When server tools ran, the token requires the appended form. When the request set an output format or forced a tool, the appended form is unavailable. With both conditions true, each form is rejected, so discard the token.

Be careful with the next step. A retry without the token runs those server tools again and bills them again, so show that cost, or the error, to your caller.